**From missing check to proof: how a Keycloak realm substitutes for grant validation**

Keycloak, an open-source identity and access management server, can accept the workload authorization grants that a self-hosted Claude Managed Agents deployment signs. It leaves three values in them unchecked, and realm configuration fills each gap.

| Value that Keycloak doesn't check | What takes its place |
| --- | --- |
| `resource` | A realm for only one deployment's agents and one MCP server with one tenant |
| `typ` | A required `platform` claim, limited to `managed_agents` |
| `agent_id` | A separate user for each agent and subagent |

The administrator and the operator both run their tests for accepting grants before the realm is used. Three of the realm's tests alter a shared setting, have a test agent call a tool, and read the session's deployment log.

The substitute for `typ` lives in a client profile's `jwt-claim-enforcer` executor. Pointing the executor at a claim that no grant carries, `platform_test` for example, must produce an `answer` of `invalid_request`.

Audience has two settings and two tests. The deployment's client has a **Custom audience mapping** from the identity provider to the realm's issuer URL, and a changed value there must produce an `answer` of `invalid_grant`. Each scope also has a mapper that carries the MCP server's URL. Changing that URL in all of them must produce `did not accept`, and this change is how a Keycloak realm covers the test with another audience.

Each of the three changes is undone after its call, and the same call must then work. All three can stop any agent while they are in place.